"How Anthropic's engineers turn ideas into AI agents" is an article by Abby Sticha, dated December 7, 2026. It belongs to Notes from the Field, an Anthropic series in which forward deployed engineers and technical deployment leads share best practices from real customer deployments. The article lays out the process that Anthropic's forward deployed engineering (FDE) team runs with customers to take a single agent from an idea to production. Its stated goal is to let enterprises run that same process with their own technical and business teams.